**What comes in the Whatagraph Marketing plugin? Names, please.**

The Claude marketplace listing for the Whatagraph Marketing plugin names these items among what it includes: account-changes, add-missing-data, budget-pacing, client-setup, creative-review, daily-check and portfolio-check. Briefly, account-changes reports what moved in the ad accounts, add-missing-data brings in spend and results from outside the connected ad platforms, budget-pacing compares spend with plan, client-setup builds one view of a client, creative-review examines ad images, daily-check is a morning check, and portfolio-check sweeps every client. A Whatagraph connector to `mcp.whatagraph.com` is included as well.